The desktop extension allowlist is a control for Team and Enterprise organizations that limits which desktop extensions members can install in Claude Desktop. A desktop extension is a local MCP server packaged as an `.mcpb` file. While the allowlist is on, Claude Desktop also checks the extensions that members already have against the organization's list. An extension that is on the list and was installed from the directory keeps working, on the condition that Claude Desktop can check it with claude.ai.